**Q: How do I get Claude Code in the terminal to send model requests through our company gateway?**

Set the **Inference provider** field in the Enterprise Admin Console. It's on the **Connection** page under **Organization settings > Desktop 3P**. Choose the provider and fill in the fields that belong to it, and Claude Code in the terminal sends its model requests to that provider or gateway.

Two providers are exceptions. If the provider is Claude Platform on AWS or Claude Models on Google Cloud (Anthropic managed), the **Inference provider** field doesn't have this routing effect for Claude Code in the terminal.